Inspecting each model run inside a single Claude request is not possible with OpenTelemetry spans from the Anthropic SDK alone. The same gap applies to Managed Agents turns, to MCP connector tools that the API runs, and to server tools that the API runs. SDK tracing captures none of these four, so the option to set up for them, alone or alongside SDK tracing, is API tracing.